Setting up a test box for a fleet-tracking dashboard, a developer searches the disk for a file holding the connection's hostname and secret. He finds nothing, because no setup container ever ran on this machine.

He is using the manual Docker Compose install of MCP tunnels on Claude Platform (research preview), the flow without programmatic access. Here both values come from the Claude Console. On the tunnel detail page, the **Domain** field shows a name of the form `abcd1234.tunnel.anthropic.com`. Clicking the eye icon next to **Token** fetches the tunnel token, and the copy icon copies it. He exports both:

```bash
export TUNNEL_DOMAIN=YOUR_TUNNEL_DOMAIN_HERE
export TUNNEL_TOKEN='eyJ...'
```

`TUNNEL_DOMAIN` is substituted into the server certificate commands and the proxy config. `TUNNEL_TOKEN` is passed from the host environment to the cloudflared container.